A maintenance supervisor at a bottling plant has a long equipment manual that his team consults constantly. He would like its contents to be something he can search while working with Claude, instead of pasting in chapters by hand.

The document skill of the CoSens plugin, listed in the Claude marketplace, covers this case. It directs Claude to upload long files and documents to cosens with a tool named `document_upload`, so that they become searchable memory. The skill carries a condition: it applies to authorized files, so the manual has to be one that is authorized for upload. Length also matters when choosing between the plugin's skills. Long material like the manual goes through document and `document_upload`, while short items such as a preference or a decision belong to the remember skill.